A product manager at a meal-kit company keeps her team's usage numbers in Amplitude and does much of her planning in Claude. She would like to reach those numbers from the assistant she is already working in instead of switching back and forth.

The Amplitude connector, listed in the Claude marketplace on claude.com, is meant for this. Its listing sums it up in one line: "Search, access, and get insights on your Amplitude data." It fits her case because it connects AI workflows to Amplitude's behavior analytics and experimentation platform, which is where her data already lives.

To set it up, she opens the listing at claude.com/marketplace/plugins/amplitude-connector and selects "Add to Claude", which opens in a new tab.